**Q: Some of my lessons are reading, some are writing, and some mix both. Does `k12-lesson-differentiation` lay out the student handouts differently for each?**

The `k12-lesson-differentiation` skill sets the format of ELA student materials by the lesson's strand:

- **Reading:** a reading guide with text excerpts if needed, annotation prompts, comprehension tasks and a response prompt.
- **Writing:** a writing frame with a mentor text excerpt (if the lesson has one), a planning organizer and drafting space with scaffolds.
- **Combined:** reading tasks followed by writing tasks, with scaffolds faded per the skill's rule R7.

Under the R7 fade, task scaffolds on the Below tier get lighter at Task 2 and stop from Task 3 onward.